What changed at a property between two dates can be read from its rent rolls, the records of units, leases and rents as of a given day. For a single Radix deal, Claude can compare two of them and report on items including concessions, rents vs. market, lease trade-out (how rent moved from one lease to the next), renewals vs. new leases, move-ins and move-outs, and occupancy. The Radix Underwriting plugin provides this through its `rent-roll-compare` skill.